# Archive, delete, restart, stop: four actions and their effect on session data

Operators of self-hosted Claude Managed Agents, where you run the server, database, and sandboxes, sometimes expect any of these actions to clear out a session. Each one does something different.

| Action | What goes | What stays |
| --- | --- | --- |
| Archive a session | Nothing | The session and its history, until you delete them |
| Delete a session through the API | The session and its history in your database | The session's ID and copies outside the database |
| Restart a server that has no database | Agents, sessions, and session history | The log, traces, and metrics that your own systems collected |
| Stop a Docker Compose stack | No volumes | Each session's `/workspace` files |

**Archiving** starts no countdown. The server never deletes a session because of its age, whether or not the session is archived.

**Deleting** can be refused while the session is running. When it succeeds, it still doesn't reach database backups, exported logs and traces, or what the agent wrote to a memory store. On Kubernetes, the session's `/workspace` volume can also stay after the delete.

**Restarting** erases this data when no database is set up, which is the default, because the server then holds it in memory. With a database, the server stores agents, sessions, and history there.

**Stopping** a Docker Compose stack leaves `/workspace` files in their volume on the Docker host, since they stay until the stack removes that volume and a stopped stack removes none. Everyone in the host's `docker` group can read the files, including clones of private repositories.